F32.A is an example of a post-2022 change to the ICD-10-CM diagnosis code set. Handling such changes correctly is the reason one Claude for Healthcare skill does not rely on remembered codes and instead checks each one against a current ICD-10-CM source. This practice is called verified lookup, and it applies to all codes produced by the ICD-10-CM Coding Skill.